Two setups need attention when connecting to the Claude API, Claude Console, or claude.ai. The first is a client or proxy on TLS 1.2 that lacks P-384; turn on P-384 or, preferably, TLS 1.3, which the Claude API will eventually require. The second is certificate pinning, where the pins should be checked. Most other clients can stay as they are. The cause is the move of these services' TLS certificates to P-384 keys.